Before beginning setup, a company whose Claude-based product takes open-ended prompts from end users and returns open-ended output may need to put a question to Anthropic. Such a product is called promptable, and not every company approved to offer Enterprise Frontier Safeguards (EFS) can offer it for that kind of product. If the company is unsure whether it can, the time to ask is ahead of the one-time EFS setup. Offering EFS for customer traffic is in beta.